So that each management quote in an earnings preview can be checked against the call transcript, one skill reserves `<blockquote>` tags for exact excerpts. Filler words and fragments stay in, and nothing is reworded, reordered, tidied or stitched together from separate passages. A point whose exact wording cannot be located is written as ordinary narrative instead, for example "Management noted that data center demand remains significant". This is the Verbatim Quote Rule of the `earnings-preview-single` skill in the S&P Global plugin.